Whenever the tanks at a public aquarium are drained for maintenance, the water-quality report agent has nothing useful to say. The Python developer handles this with an `enabled` column in her own database, and keeps a second script for staff who want a report right away.

The agent is set up as a deployment in Claude Managed Agents (beta), and deployments carry lifecycle methods that other resources lack, covering both needs:

```
client.beta.deployments.pause     # maintenance begins
client.beta.deployments.unpause   # tanks refilled
client.beta.deployments.run       # staff request a report
```

These sit alongside `create`, `update` and `archive`. For a temporary stop, `pause` is the fit, since `unpause` is its counterpart. The runs can be read with `client.beta.deployment_runs.list` and `retrieve`. TypeScript uses the same deployment method names, and the Go methods for deployments are not yet documented.